A graduate student writing about how software firms adopt new AI tools wants named companies, not anonymous anecdotes, and she wants to know what they did before a model reached the public. Anthropic's article "Behind the model launch: What customers discovered testing Claude Opus 4.6 early," published February 9, 2026, gives her four. Harvey, bolt.new, Shopify and Lovable each gave Anthropic a look inside their early access period with Claude Opus 4.6. Early access is the short window in which a small group of customers works with a model days before its public release. The article covers the approaches the four teams took, the breakthroughs they found, and what they learned before anyone else had the model.